**Design note: desktop automation agent on Amazon Bedrock with Claude Fable 5.2**

*Goal.* An agent operates a desktop application for many turns, and the team would like to run it on Claude Fable 5.2 through Amazon Bedrock. This note records what the design may rely on. The findings are the same for Claude Mythos 5.2.

*Endpoint.* Both models are reachable on Bedrock only through `bedrock-runtime`. A "Yes" for Bedrock in general therefore does not answer whether a feature works here. We go by what `bedrock-runtime` lacks.

*Features we will not count on.* Anthropic's docs list neither model on Bedrock for the following:

| Area | Not listed |
|---|---|
| Own-machine control | SDK classes that connect computer use or browser use to your own desktop or browser |
| Context handling | On-demand, background and keep-tail compaction; the tool runner compaction helper |
| Tools | Mid-conversation tool changes |
| Fallbacks | Fallback credit |

The first row affects the core of this agent, since the plan was to connect computer use to our own desktop through those SDK classes. The second affects long sessions, so the design cannot assume any of the listed compaction variants. Because of the third, we plan for a tool set that is fixed when the conversation starts.

*Prompt caching.* Automatic caching, requested with a top-level `cache_control` field, returns a 400 on `bedrock-runtime`. The agent will place explicit cache breakpoints.

*Outcome.* The desktop connection is unresolved on this platform and model. The team will either move the agent to the first-party Claude API or find another way to build that part.